**`get_recording_resource` (Zoom MCP tool)**

`get_recording_resource` retrieves recording resources through Zoom's hosted MCP server, as documented in the `zoom-mcp` skill of the partner-built Zoom plugin for Claude. Its one required parameter is `meetingId`. The tool also accepts `types`, `clip_num`, `play_time`, `raw_passcode` and `encode_passcode`. The OAuth token used for the call must include the scope `cloud_recording:read:content`.

```text
get_recording_resource  meetingId: "MEETING_UUID_OR_RECORDING_ID"
```